At an accounting practice, the office manager suspects that staff lean on Claude in spreadsheets far more than in email, and she wants figures before planning the next workshop. The Claude API's List User Activity endpoint, `GET /v1/organizations/analytics/users`, separates this in `office_metrics`. Her firm needs a Claude Enterprise plan and an API key with the `read:analytics` scope.

The object holds four parts, `excel`, `outlook`, `powerpoint` and `word`, and all four share the same six fields:

```json
"excel": {
  "connectors_used_count": 0,
  "distinct_connectors_used_count": 0,
  "distinct_session_count": 0,
  "distinct_skills_used_count": 0,
  "message_count": 0,
  "skills_used_count": 0
}
```

Because the shape repeats, she can set `office_metrics.excel.message_count` against `office_metrics.outlook.message_count` for each person, then do the same for sessions, skills and connectors.